**Why does my `^ERROR` regex miss some tool output?**

*It matches in my unit tests but skips certain results in live Inference hooks traffic.*

The line probably no longer starts with your text. The API can add short text for Claude to the transcript that Inference hooks (Claude Enterprise only) send your AI security server. Examples are a header in a result and a prefix on each line of late output, meaning output that an async tool sends after the conversation has moved on from the call. A rule anchored to the start of a line, or one that spans several lines, can miss that output. Drop the anchor where you can and match inside a single line.